**Need one Claude response of about 200K tokens. Mythos 5.1 an option?**

No: Claude Mythos 5.1 tops out at 128K output tokens on the synchronous Messages API. A beta header, `output-300k-2026-03-24`, allows up to 300k output tokens on the Message Batches API, but Claude Mythos 5.1 is not among the models listed for it.

The listed models are:

- Claude Opus 5.5, Claude Opus 5, Claude Opus 4.8, Claude Opus 4.7, Claude Opus 4.6
- Claude Sonnet 5.5, Claude Sonnet 5, Claude Sonnet 4.6
- Claude Haiku 5.5

For a single 200K-token response, send a Message Batches API request to one of those models with the beta header. The higher limit applies to batches, not to synchronous calls.